**How many kinds of lines should a code map playground have, and how do I put arrowheads on them?**

Define 3-5 connection types, each with a visual style distinct from the others. That is the guidance in the code map template of the playground skill, part of the Playground plugin in Anthropic's claude-plugins-official repository. For arrowheads, the template uses SVG `<marker>` elements. Its example is a blue arrowhead: a marker with `orient="auto"` that contains a small triangular polygon filled with #3b82f6, the same blue the template assigns to `data-flow` connections.

```html
<marker id="arrowhead-blue" markerWidth="8" markerHeight="6" refX="7" refY="3" orient="auto">
  <polygon points="0 0, 8 3, 0 6" fill="#3b82f6"/>
</marker>
```